Grace leads a payments team and wants a new validation rule added to a backend service. She can state the correct behavior precisely, but she has no time to supervise the coding and wants evidence that the result works.

Test-driven development in a Claude Code cloud session covers both needs. A cloud session runs Claude Code on cloud infrastructure with code from a GitHub repository. In test-driven development, tests come first: Claude writes tests that define the expected behavior, then implements code to make them pass. This works particularly well for backend changes whose behavior can be validated through automated testing. The tests give Claude clear validation criteria, and it uses test failures to identify and fix problems without supervision. Grace describes the rule, asks for tests before implementation, and starts the session. The task is self-contained and doesn't require her input once started.